A dashboard built by an operations intern says that nobody at his company has finished a Claude Academy course, which he knows is wrong. His code compares each record's `status` directly with the string `"completed"`, and the comparison never matches.

The Claude API's List Academy Enrollments endpoint (`GET /v1/organizations/academy/enrollments`) returns `status` as an object with a `type` key rather than as a plain string:

```json
"status": {
  "type": "enrolled"
}
```

The fix is to read `status.type`. The documented types are `enrolled`, `in_progress`, `completed` and `withdrawn`, and a `completed` status also carries `completed_at`, which is null when the date is not known. Any `type` that the code does not recognize should count as not completed.

Calls need an Admin API key with the `read:academy` scope. Only Claude Enterprise organizations can use the endpoint, not Claude Platform (Claude Console) organizations or those with HIPAA readiness enabled.